Claude's memory feature started rolling out to Pro and Max plan users according to an Anthropic update dated October 23, 2025. Like Team and Enterprise users, they get project-scoped memory, meaning each project has its own separate memory; full control to view and edit what Claude remembers; and Incognito chat for conversations that do not save to memory. An editor's note on the post, "Bringing memory to Claude," says that mentions of Max from before October 30, 2026 include what are now the Max and Ultra plans.